When a law school clinic's student cohort departs, each active case gets its own handoff memo, and one more document then covers the cohort as a whole. In the legal-clinic plugin from Anthropic's claude-for-legal repository, the per-case memos come first and the cohort-wide document follows, stored in the same semester folder as `~/.claude/plugins/config/claude-for-legal/legal-clinic/handoffs/[semester]/_summary.md`. This document is the cohort summary, and the skill that generates it is `/semester-handoff`.